`'warn'` is the default log level of the Anthropic TypeScript SDK and sits in the middle of five. It shows warnings and errors. Two levels are more verbose: `'info'` adds info messages, and `'debug'`, the most verbose, adds debug messages on top of those. Two are quieter: `'error'` shows only errors, and `'off'` shows no log messages.

```typescript
const client = new Anthropic({
  logLevel: "error" // only errors
});
```